A support operations manager merged a large batch of plugin changes twenty minutes ago. Her agents still see the old behavior in Claude, and she worries that a bad commit could leave them with no tools.

Her company's Enterprise plan uses a plugin marketplace synced from GitHub, a feature of Team and Enterprise plans. In each sync, Cowork compares the repository's latest commit with the commit it last synced and skips the run if nothing changed. Otherwise it reads the manifest, validates each plugin, and updates the marketplace's plugins to match the repository's current state. Depending on the number of plugins, this can take up to 30 minutes, so the sync may still be running.

A failed sync doesn't take tools away: members keep the last synced version of each plugin. She would then check the failure message, fix the repository, and re-sync.